`media_processing_failed` is an HTTP 400 error code of the Claude Messages API (`POST /v1/messages`). It reports that the content of one or more images or documents is corrupt, is not the kind of file the block takes, or cannot be rendered. Replace or remove each block in `paths`, then retry. Token counting stops at the first PDF that fails, and in that case lists only that block.